**The non-cached baseline call**

A non-cached call is a Claude API request whose content blocks carry no `cache_control` field, the setting that enables prompt caching. The Claude Cookbook prompt caching tutorial (August 14, 2024) used one as its baseline: `claude-sonnet-4-5` processed every input token normally, about 187k of them, since the prompt held the text of Pride and Prejudice. In the Python code, `book_content` is the novel's text and `TIMESTAMP` is the current time as an integer; the block has no caching field:

```python
{
    "type": "text",
    "text": str(TIMESTAMP) + "<book>" + book_content + "</book>",
}
```